An attorney deciding whether a mark can be used, or whether a product is free of blocking patents, can start from a research package rather than a blank page. Anthropic's claude-for-legal IP Counsel Plugin produces that package as first-pass triage only; it is not a clearance opinion, and, per the plugin's README, each run says so. Trademark screening comes from `/ip-legal:clearance`, and freedom-to-operate screening comes from `/ip-legal:fto-triage`.